**Q: For a conglomerate, I assume Anthropic's dcf-model skill just blends the divisions into one growth rate and runs a single DCF. Correct?**

No, it recommends the opposite. For multi-segment companies, the dcf-model skill in Anthropic's financial-services GitHub repository calls for a separate discounted cash flow (DCF) analysis for each business unit, with different growth rates and margins by segment. The results feed a sum-of-parts valuation, in which the values of the individual units are added together. The skill also says to consider synergies. Multi-segment companies are one of four common variations that it describes, alongside high-growth technology companies, mature or stable companies, and cyclical companies.